Participants in Agent Battle, a 45-minute Claude Managed Agents workshop demo, have an agent steer a Minecraft bot with the goal of mining diamonds. Knowledge about where those diamonds are found comes packaged as a skill whose frontmatter description is "Where diamonds spawn in Minecraft 1.20." That skill is named `mining`, and it lives in Anthropic's anthropics/cwc-workshops repository on GitHub under the path agent-battle/skills/mining/SKILL.md.